A clinic receptionist posted that the afternoon staff meeting was cancelled, yet two colleagues turned up anyway. Her message opened with a greeting and some background, and the cancellation came in the fourth line. The slack-messaging skill, from the partner-built Slack plugin in anthropics/knowledge-work-plugins, addresses this under "Lead with the point." It advises putting the most important information in the first line of a Slack message. The reason it gives is that many people read Slack on mobile or in notifications, where only the first line shows.

Rewritten that way, her post begins with the news and leaves the background for later:

```
*Today's staff meeting is cancelled.*

We'll pick a new time next week.
```

The single asterisks are bold in mrkdwn, Slack's markup syntax.